**Question:** An hour ago I lowered the budget on my Managed Agents deployment from $10 to $3, but a session that was already running has gone well beyond $3. Did the update fail?

**Answer:** A successful update wouldn't have touched that session. In Claude Managed Agents (beta), a deployment's budget is copied onto each session at the time the deployment starts it. Your running session kept the $10 copy it began with, and only sessions started after the change receive the $3 cap (`"amount": "300"`, in cents).

The copying has a second consequence: the budget bounds each run separately and does not limit the deployment's cumulative spend. Five runs under a $3 budget each have their own $3 ceiling.